**Why approved apps don't all give Claude the same access**

After a user approves a browser or a trading platform, Claude gets view only access to it. An approved terminal or IDE gives Claude click only access. Most remaining apps come with full access. These differences follow from the app's category, which sets Claude's level of control during computer use in the Claude Code CLI. Team and Enterprise plans have that feature as a public beta, Pro, Max, and Ultra plans include it, and it runs on macOS 14 or newer.